Cost pressure on a Claude Opus 4.7 workload is a reason to choose `medium` effort, while going all the way to `max` needs evals showing measurable headroom at `xhigh`. On Claude Opus 4.8, a step down to `medium` or `low` waits until measurements prove that the lower level keeps quality intact. Absent those reasons, most work where intelligence matters, apart from coding and agentic tasks, belongs at one effort level: `high`. Treat it as the level to use on Claude Opus 4.8 and as the floor on Claude Opus 4.7.